**`older` and `recent` in the Python pattern**

`older` and `recent` are the two slices at the heart of keep-tail compaction with the Claude Python SDK (beta). The first is summarized and the second is kept verbatim, with `KEEP_TURNS` giving the number of turns to keep.

```python
split = -2 * KEEP_TURNS
older, recent = history[:split], history[split:]
summary = client.beta.messages.create(
    model="claude-opus-5-6",
    max_tokens=16000,
    system=SYSTEM,
    betas=["compact-2026-09-04"],
    messages=older,
    compaction={"type": "summarize"},
)
if summary.stop_reason == "compaction":
    history = [{"role": "assistant", "content": summary.content}, *recent]
```

`SYSTEM` is the conversation's system prompt. With any other `stop_reason`, `history` keeps its previous contents.